An A/B test is coming up for a greeting-card verse generator: `claude-opus-4-8` against `claude-fable-5-2`. The developer wants both arms to appear in the team's monitoring tool so the comparison isn't lopsided.

Claude Platform's OpenTelemetry export, in which the Claude API can emit a span for each model request, supports both. The supported models are:

- Opus: `claude-opus-5-6`, `claude-opus-5-5`, `claude-opus-5`, `claude-opus-4-8`, `claude-opus-4-7`, `claude-opus-4-6`, `claude-opus-4-5-20251101`
- Sonnet: `claude-sonnet-5-6`, `claude-sonnet-5-5`, `claude-sonnet-5`, `claude-sonnet-4-6`
- Haiku: `claude-haiku-5-5`, `claude-haiku-4-5-20251001`
- Fable: `claude-fable-5-2`, `claude-fable-5-1`, `claude-fable-5`
- Mythos: `claude-mythos-5-2`, `claude-mythos-5-1`, `claude-mythos-5`, `claude-mythos-preview`

To receive the spans, an organization admin adds a destination in the Claude Console, giving the observability platform's OTLP endpoint and its authentication. If the two arms run in different workspaces, the destination's **Workspaces** setting has to include both.